**Shared git settings stored in the repo**

Mei's team keeps a git config file inside their repository, and everyone points an `include.path` entry at it. On her Linux machine, `claude --cloud` won't upload the project to a Claude Code cloud session.

On macOS, Linux, and WSL, Claude Code refuses to bundle and upload a local repository when the git configuration includes a file that sits inside the checkout. The error contains `Not uploading this working tree:`. Mei can move that file outside the working tree or remove the include, then retry.

A related refusal applies on the same platforms. Claude Code declines the upload when it can't follow a git setting that affects which attribute rules apply to the files, such as `core.attributesFile` set in an included config file. That refusal message names the setting and the fix.